Three pieces support asking Claude about properties managed in UpHome Admin: a link to ai.up.homes, guidance on answering UpHome questions, and a weekly report on a single project. These are, in the same order, the Uphome Control connector, the "control" skill and the /project-health command. All three appear under "What's included" on the Claude marketplace listing for the UpHome Control plugin, which is read-only and intended for UpHome customers in the European Union.